**One check at the end should be enough for a PDF form filling Agent Skill, surely?**

Anthropic's example workflow checks at two points. Step 3 tests the field mapping, the `fields.json` file holding a value for each form field, before anything is filled:

```bash
python scripts/validate_fields.py fields.json
```

Any validation errors have to be fixed before continuing. Step 4 then fills the form, and Step 5 examines the finished PDF:

```bash
python scripts/verify_output.py output.pdf
```

If that verification fails, the workflow returns to Step 2, where `fields.json` is edited, and proceeds again from there. The first check looks at the input to the fill and the second at its result. Writing each as its own step prevents Claude from skipping critical validation.